**Support reply: repeated cache writes from a Go service**

Hello,

You asked why your Go service shows a cache write on resuming requests where you expected a cache read. You're using Resumable Messages with prompt caching on Claude Models on Google Cloud (Google managed).

First, how a resuming request (one that continues a paused turn) is counted. The incomplete block, which was unfinished at the pause, goes to `input_tokens`. The complete blocks up to a cache breakpoint are counted as either cache writes or cache reads. Your question concerns which of those two they become.

Two causes are listed for your platform as platform differences. On Google managed, the order of a request's JSON fields can lead to another cache write, and so can a change to `max_tokens`. The Go SDK names that parameter `MaxTokens`, as does C#. Colleagues working in PHP will know it as `maxTokens`, and in Java it's `.maxTokens()`. Please compare the bodies of two consecutive requests for both field order and that value.

Timing is worth checking too. Your responses are long, and a 5-minute cache can expire before one of them ends. When that happens, the resuming request writes the prompt to the cache again.

You also asked where else the feature runs. It's in beta under the header `resumption-2026-10-08`, and beyond Google managed its platforms include Claude Models on Google Cloud (Anthropic managed), Microsoft Foundry, Claude Platform on AWS and the Claude API.

Regards,
Developer support